A long Claude conversation may need a new instruction, a different set of tools, or a different level of token spending, all without losing its prompt cache. For the instruction, a mid-conversation system message leaves both the top-level system prompt and the earlier cached prefix as they are. For the tools, mid-conversation tool changes offer or withdraw them while the tools array stays the same. For token spending on later turns, a per-message `output_config` changes the effort level, a feature that Claude Platform calls per-message effort.